**Deleting the old SSH settings folder without emptying mounts**

Removing a folder that still has mounts empties those mounts, so the leftover settings folder on a host for Claude Desktop SSH remote sessions is deleted last and with care. If the leftover isn't a link, root shuts other accounts out of it and lists its mounts:

```bash
[ ! -L /etc/claude-desktop-ssh.old ] && chown root:root /etc/claude-desktop-ssh.old && chmod 0700 /etc/claude-desktop-ssh.old
grep ' /etc/claude-desktop-ssh\.old' /proc/self/mountinfo
```

Everything that `grep` prints gets unmounted. The deletion waits for two conditions: the host has gone through its next restart, and nobody needs the folder anymore. Only then does root run:

```bash
rm -rf -- /etc/claude-desktop-ssh.old
```